A podcast-notes tool has a config field for handling stale reasoning, and its default serializes to `null`. The author assumed `null` meant "ignore problems." Then a switch from Claude Opus 5.5 to Claude Opus 5.6 brought 400 errors whenever the app rewrote an earlier message.

That field feeds `thinking.block_binding.prefix_mismatch_behavior`, a setting added by the beta header `thinking-binding-controls-2026-08-01`. It governs thinking blocks that fail the prefix check because `system`, `tools`, or an earlier message changed. Unset or `null`, it leaves the result to the model receiving the request.

Claude Fable 5.2, Claude Mythos 5.2, Claude Mythos 5.1, Claude Opus 5.6, and Claude Sonnet 5.6 return a 400 error. Claude Fable 5.1, Claude Opus 5.5, Claude Sonnet 5.5, and Claude Haiku 5.5 may return the error or let the blocks through. Message Batches API items with the setting unset get no error. Setting `"error"` or `"drop_block"` gives one result.